Close to a deadline, a developer asks Claude to add a tool to a TypeScript connector that her team built on the older version of its toolkit. She wonders whether Claude will insist on an upgrade or keep bringing it up.

Under the mcp-builder skill from Anthropic's anthropics/skills repository, it should do neither. When a project already uses v1 (`@modelcontextprotocol/sdk`) of the MCP (Model Context Protocol) TypeScript SDK, the skill tells Claude to inform the user once, in a sentence or two, of three things: v2 (`@modelcontextprotocol/server`) is the current stable release, v1 receives only bug and security fixes, and this command migrates the project:

```
npx @modelcontextprotocol/codemod@latest v1-to-v2 .
```

After that single notice, Claude is to continue with v1 unless the user asks to migrate, so the decision stays with her.